**Keeping a noisy background job's Claude calls out of traces (TypeScript)**

*So we've got this nightly script that makes a pile of Claude calls, and I'd rather not see spans for any of them. Can the Anthropic SDK client itself opt out of OpenTelemetry?*

It can. Give the constructor `openTelemetry: false`, and the client you get back has OpenTelemetry tracing turned off:

```typescript
import Anthropic from "@anthropic-ai/sdk";

const quietClient = new Anthropic({ openTelemetry: false });
```

Route the nightly script's requests through `quietClient`. The option normally takes an object with settings like `tracerProvider` and `traces`; in the Anthropic TypeScript SDK the plain boolean `false` goes in that same spot to disable tracing for the client being built.